**Making an MCP load test fail in CI**

A load test of an MCP server can finish with many failed calls and still look like a pass, because the MCP Inspector CLI returns `0` from any completed `--load` run that has no threshold or baseline. Setting a limit changes that. With a threshold such as `--load-max-p99 250`, or with a baseline, a breach ends the run with exit code `10`. The CLI still prints its summary before exiting, and the `code` in the stderr JSON envelope says which check tripped, such as `load_regression` or `load_p99_exceeded`.